`AnthropicFoundry` is the client that the Anthropic TypeScript SDK offers for Microsoft Foundry. It is provided by a platform package, `@anthropic-ai/foundry-sdk`, which has its own install command:

```bash
npm install @anthropic-ai/foundry-sdk
```

Foundry is one of several platforms with a dedicated TypeScript package and client for Claude. Others include Amazon Bedrock, Claude Platform on AWS and Claude Models on Google Cloud.